Before connecting a museum's exhibit guide to the live Claude API, a developer builds a mock server that replays recorded stream events for tests. The guide will show a count of how much Claude has reasoned, and he needs a fixture with the right shape.

That count comes from the estimated token count, a beta feature enabled by the `thinking-token-count-2026-05-13` beta header. An event with an estimate looks like this:

```sse
event: content_block_delta
data: {"type":"content_block_delta","index":0,"delta":{"type":"thinking_delta","thinking":"","estimated_tokens":150}}
```

The outer type is `content_block_delta`, and `estimated_tokens` sits inside `delta`, next to `thinking`. Here `thinking` is empty, and the event reports roughly 150 reasoning tokens since the last estimate. A second fixture should set `estimated_tokens` to `null`, the value for an event with no estimate. Estimates come with any `display` value on Claude Opus 5.6 and Claude Sonnet 5.6, and with any except `"summarized"` on other models.